**I assumed the Meta VR plugin for Claude was only a bundle of skills, with nothing running on my own machine. Is that right?**

Not quite. The Meta VR plugin in the Claude marketplace includes a component called Metavr, and its listing marks that component as running on your computer. Alongside it come agent skills for Meta VR and Horizon OS development, among them `hz-android-2d-porting`, `hz-api-upgrade`, `hz-immersive-designer`, `hz-iwsdk-webxr`, `hz-metavrx-layout-sdk` and `hz-metavrx-ui-set`. Those six deal with porting Android 2D apps, upgrading SDK versions, designing VR/MR experiences, building WebXR apps, laying out multi-window experiences and building app UI.